Ingrid runs a documentation team and has a Python job in which Claude revises help articles. She wants one setting that governs how tool use is approved for the whole run. For another project, a colleague has built an approval tool on an MCP (Model Context Protocol) server and wants permission questions routed to it.

Two fields of `ClaudeAgentOptions` in the Python Agent SDK cover these needs. `permission_mode` (`PermissionMode | None`) sets the permission mode for tool usage; `"acceptEdits"` is one value. `permission_prompt_tool_name` (`str | None`) names the MCP tool used for permission prompts. Both default to `None`.

```python
from claude_agent_sdk import ClaudeAgentOptions

ingrid_options = ClaudeAgentOptions(permission_mode="acceptEdits")


def colleague_options(approval_tool: str) -> ClaudeAgentOptions:
    return ClaudeAgentOptions(permission_prompt_tool_name=approval_tool)
```

Calls that `permission_mode` auto-approves do not invoke a `can_use_tool` callback.